**Four tasks to hand to an Owner**

Adding usage credits, turning on the GitHub connector, setting the monthly spend limit and choosing a build environment are tasks to request from an Owner of the Claude organization. The first two come before setup begins. The last two come partway through, and the build environment matters only when one is needed. This division of work applies when the person setting up PR Steward, Claude's feature for pushing fixes to pull requests, holds the Claude Ship Admin permission and no Owner role.